**Exploit chain**

An exploit chain is an attack in which the attacker links several individually minor weaknesses into a path to something serious. Anthropic reported in October 2026 that one theme emerged across the organizations in Project Glasswing, its limited access program for defenders of critical infrastructure: existing cybersecurity tools can identify single vulnerabilities in a silo, but exploit chains are much harder to trace.